stdio is one of the Model Context Protocol (MCP) server types in the quick reference of plugin-dev's mcp-integration skill for Claude Code plugins. The table gives its transport as a process, says it is best for local tools and custom servers, and lists environment variables as its authentication method. The skill shows such variables passed through `env`:

```json
{
  "command": "python",
  "args": ["-m", "my_mcp_server"],
  "env": {
    "DATABASE_URL": "${DB_URL}",
    "API_KEY": "${API_KEY}",
    "LOG_LEVEL": "info"
  }
}
```